Carlos manages two groups of Claude Code machines at a fintech startup. At the eight-hour limit, sessions on the older group are always terminated, while sessions on the newer group often wind down and can be picked up later.

The difference is the runner version in his Claude Code self-hosted environment (public beta on Team and Enterprise plans), where runners host cloud sessions inside his network. The limit is `--kill-session-after-min`, a backstop for runaway sessions.

On v2.1.260 or later, a session that reaches the limit isn't terminated outright. The runner gives it a grace window, 15 minutes by default, which Carlos can change with `SELF_HOSTED_RUNNER_MAX_LIFETIME_GRACE_MS`. Only a session still on the runner when the window ends is terminated.

Before v2.1.260, the runner terminated every session at the limit, after waiting at most the grace window for a running turn to finish. Upgrading the older group gives it the newer behavior.